Cache reads in Claude prompt caching fall into three price tiers, each a percentage of the model's base input price. The 2.5% tier covers Claude Fable 5.2, Claude Mythos 5.2, Claude Fable 5.1, and Claude Mythos 5.1. The 5% tier covers Claude Opus 5.6, Claude Opus 5.5, Claude Sonnet 5.6, and Claude Sonnet 5.5. Other models, Claude Opus 4.6 among them, are charged 10%.